**Code review: an enrollment script for an Enterprise Frontier Safeguards platform on Amazon Bedrock**

A company that serves Claude to its own end customers through Amazon Bedrock wanted to offer them Enterprise Frontier Safeguards (EFS). An engineer proposed this AWS CLI command:

```bash
aws bedrock put-trusted-access-program-account-enrollment \
  --program-identifier anthropic-efs \
  --opt-in enabled \
  --region us-east-1
```

**Comment 1: this opts the account in to the wrong program.** A platform enrolls in `anthropic-efs-platform`. Account-wide EFS defeats the isolation between end customers, and requests that name no linked project can fail with a 400 error. The same holds if EFS is enabled for the AWS Organization. EFS belongs only on the projects of eligible end customers, each attested separately.

**Comment 2: two explicit opt-outs are missing.** Both `anthropic-efs` and `anthropic-edc` (Enterprise Data Controls) need to be disabled, so the account does not inherit them should its AWS Organization enroll.

**Comment 3: approval comes first.** Anthropic reviews the platform application. Enroll once the status check returns `eligible`.

The revised sequence:

```bash
# Check for status "eligible" before continuing
aws bedrock get-trusted-access-program \
  --program-identifier anthropic-efs-platform \
  --region us-east-1

aws bedrock put-trusted-access-program-account-enrollment \
  --program-identifier anthropic-efs \
  --opt-in disabled \
  --region us-east-1

aws bedrock put-trusted-access-program-account-enrollment \
  --program-identifier anthropic-edc \
  --opt-in disabled \
  --region us-east-1

aws bedrock put-trusted-access-program-account-enrollment \
  --program-identifier anthropic-efs-platform \
  --opt-in enabled \
  --region us-east-1
```

**Comment 4: confirm the target account.** These opt-outs must not run against an account that uses EFS for the company's own traffic or has zero data retention. Turning off EFS and Enterprise Data Controls there could also end that zero data retention.